The founder of a coffee subscription business produced fresh style rules an hour ago in the same conversation, but an older saved copy still sits in his project folder. He asks for a newsletter and worries about which version will shape it.

The brand-voice-enforcement skill in Tribe AI's Brand Voice plugin for Claude Cowork settles this with a fixed search order, and it tells Claude to stop as soon as guidelines are found:

1. Guidelines generated earlier in the session via `/brand-voice:generate-guidelines`.
2. The local file `.claude/brand-voice-guidelines.md` in the user's working folder.
3. Asking the user.

If the founder's new rules came from that command, they are already in the conversation and are used directly, so the search never reaches the older file. The skill puts session-generated guidelines first because it regards them as the freshest and as reflecting the user's most recent intent.